After finding a customer's company in Anthropic's file of qualifying businesses, a developer at a code-review tool vendor drafts an email saying that zero data retention (ZDR) is now active and asking the customer to confirm.

The email is premature, and the request is unnecessary. On Claude Platform, a match on the ZDR eligibility list doesn't turn on ZDR by itself. The vendor has two more jobs: marking the end customer (the vendor's customer) as eligible, which requires a user profile for that customer, and separating their traffic from that of customers who aren't eligible. The end customer doesn't have to do anything.

While matching, he records three things for each end customer: the ID of the list version, which starts with `elst_`, the date, and the result. He needs the ID later to mark each eligible end customer.